The sub account endpoints in the Zoom plugin's granular OAuth scopes reference (granular-scopes.md, in Anthropic's knowledge-work-plugins repository) mostly carry a single `:master` scope. "List sub accounts" has `account:read:list_sub_accounts:master`, "Create a sub account" has `account:write:sub_account:master`, and "Disassociate a sub account" has `account:delete:sub_account:master`. "Get sub account details" is the exception, with both `account:read:sub_account:master` and `account:read:sub_account:admin`.